**Comparison: what is missing from a state's main Medicaid manual index**

The fraud-detection skill in the anthropics/healthcare repository keeps a scrape checklist, `STATES.md`, whose notes record services that have no manual of their own or that sit outside the main index. The gaps fall into four kinds.

**Brokered transportation.** Non-emergency medical transportation (NEMT, or NET in some states) is brokered in South Carolina, Iowa, Arkansas, Rhode Island, Delaware and DC. For South Carolina, Iowa and Delaware, the checklist adds that there is no NEMT manual. Alabama differs: it has no ambulance/NET billing chapter, so Alabama Admin Code 560-X-18 was used instead.

**Laboratory policy without its own document.** Utah, Montana, Vermont and DC have no standalone Lab manual, New Mexico has no standalone Lab rule, and Nebraska has no standalone Lab chapter. In two states the checklist says where lab is covered: inside the Physicians manual in South Carolina, and inside OAR Division 130 Medical-Surgical in Oregon.

**Carve-outs to another body or site.** Pharmacy is carved to a pharmacy benefit manager (PBM) in Idaho, at idaho.fhsc.com, and in Wyoming. Wyoming's home- and community-based services (HCBS) waivers are on health.wyo.gov. Alaska's HCBS/PCS is under DSDS and does not appear on its billing-manual index.

**Limited or incomplete manual sets.** Hawaii's Med-QUEST FFS Provider Manual has 21 per-chapter PDFs, but the checklist calls it residual because Hawaii is mostly a managed-care state. New Hampshire's MMIS portal carries Volume I and 30 per-type Volume II PDFs, with no standalone Physician, DME or Pharmacy manual.